**Q: I'm looking at the Slack × Claude Managed Agents bridge in anthropics/claude-quickstarts. I assume it keeps a database somewhere so it knows which Slack thread to answer in?**

It doesn't. The bridge in the `managed-agents/slack` directory is a stateless webhook bridge. When someone mentions the bot, Slack sends an `app_mention` event, and the bridge creates a Managed Agents session that carries routing metadata (`slack_channel` and `slack_thread_ts`). Claude runs on Anthropic infrastructure until the session goes idle, at which point the `session.status_idled` webhook fires. The bridge then retrieves the session, reads that metadata and posts the reply in the Slack thread with `chat.postMessage`. The session's metadata is the only routing state, so there is no database and no mapping table.